Nadia changes her language-practice app so that each turn builds on the previous response instead of resending the whole chat. Most screens work, but one screen with extra request options returns HTTP 400.

She has adopted Threads in the Claude API's Messages API (`POST /v1/messages`) by adding the `thread` field. The value of `error.details.error_code` is `thread_unsupported_request`, which means the request combines `thread` with something that Threads do not support. That can be a request field or an organization setting, so the cause is not always visible in her code. The error's `unsupported`, when present, names it.

Nadia can send the full conversation without `thread` on that screen, or she can change the field in question and keep using the Thread.